Microsoft Foundry has two model lists for async tools, the Claude Messages API feature that lets a slow tool's result arrive after the conversation has moved on. The list for Microsoft Foundry (hosted on Azure) is the shorter one, with seven models: Claude Opus 5.5, Opus 5, Opus 4.8, Sonnet 5.6, Sonnet 5.5, Sonnet 5, and Haiku 5.5. It omits Claude Opus 5.6, every Claude Fable model, and every Claude Mythos model, all of which appear on the 14-model list for Microsoft Foundry (hosted on Anthropic).